**Making a Claude Code skill run only when you ask for it**

A skill with side effects should not start because Claude judged it relevant to a task. Claude Code supports user-only skills for this case: they run only when the user names them, and they consume no context before that moment, since not even the description loads. To make a skill user-only, add this line to its frontmatter:

```yaml
disable-model-invocation: true
```